The ruby-lsp plugin for Claude Code documents a Bundler installation as an alternative to installing the gem directly. Its README says to add this line to the Gemfile:

```ruby
gem 'ruby-lsp', group: :development
```

After that, run:

```bash
bundle install
```

The direct install, `gem install ruby-lsp`, is the method that the README labels as recommended.